**The tied set as a fallback**

Each result of a measured latency search on a Claude API workload lists a tied set, the configurations that tied with it. That list matters if the final re-run goes badly. When the result fails the quality bar there, or breaks the limit placed on a second wait, the next member of the tied set replaces it, or else the next eligible configuration does. Eligible means clearing the bar, holding any limit on the second wait and staying within the cost limit. The replacement is then re-run itself.